One trial run went well, and a paralegal is tempted to start relying on the instructions he wrote for reviewing NDAs with Claude. Anthropic's November 19, 2025 guide to creating Skills (custom instructions in a SKILL.md file) recommends systematic testing before deployment, because it reveals gaps in instructions, ambiguous descriptions and unexpected edge cases. The test matrix has three scenarios.

Normal operations are typical requests the skill should handle perfectly. Edge cases are incomplete or unusual inputs, such as missing data, unexpected file formats or ambiguous instructions; here the skill should produce degraded but useful output or explain what is needed to proceed. Out-of-scope requests seem related but should not trigger the skill. For an NDA review skill the guide suggests "review this employment agreement" or "analyze this lease," where the skill should stay dormant and leave the request to other skills or general Claude capabilities.